Status 401 from the Admin API member sign-out endpoint, `POST /v1/organizations/users/{user_id}/sign_out` (beta, Claude Enterprise), points to the key. It covers four cases: the key is missing, it is invalid, it has been deleted, or it was created for a parent organization and isn't bound to one organization. A key that only lacks the `write:members` scope gets 403 instead.